**Keeping the path to your server while removing the internet**

Suppose sandbox pods should talk to your servers and the dispatcher but to no website. In self-hosted Claude Managed Agents on Kubernetes, that takes three settings: the mode, a host entry pairing the server's name with its IP address, and a selector for the server pods on port 8400. Together they form the `egress` block for `mode: closed`:

```yaml
egress:
  mode: closed
  closed:
    hosts:
      - name: cma-server.cma-server.svc
        address: 10.96.0.20   # your server's address
  cmaServer:
    pods:
      namespace: cma-server
      matchLabels:
        anthropic.com/role: server
    port: 8400
```

Swap it in for the whole old block in `cma-values.yaml` and fill in your address. On a running install, the switch erases all `/workspace` files for good.